**Migration plan: four manual habits the Rate Limits API replaces**

Platform teams often begin by managing Claude API limits on the Claude Console's Rate limits page (`platform.claude.com/spending/rate-limits`). The Rate Limits API exposes the same information to code, for the organization and for each workspace, and can also set or clear a workspace's limits. It requires Admin API credentials.

**Habit 1: copying numbers into a proxy's config file.** Those constants drift out of date when Anthropic adjusts your limits. Have the proxy or gateway fetch the current values when it starts, then refresh them on a schedule.

**Habit 2: editing workspace limits by hand.** Move this into provisioning automation, which can apply a workspace's limits and remove them again through the API.

**Habit 3: guessing how much room is left.** Pull past usage from the Usage and Cost Analytics API and compare it with the configured limits to see the headroom.

**Habit 4: trusting that nobody changed anything.** A workspace override is a limit stored on the workspace itself. An audit job can read the overrides and verify that they match what the provisioning automation expects.

Habits 1 and 3 start from the organization-level accessor, while habits 2 and 4 use the workspace-level one:

| SDK | Organization limits | Workspace limits |
|---|---|---|
| Python | `client.organization.rate_limits` | `client.organization.workspaces.rate_limits` |
| TypeScript | `client.organization.rateLimits` | `client.organization.workspaces.rateLimits` |
| PHP | `$client->organization->rateLimits` | `$client->organization->workspaces->rateLimits` |